How does an admin know that the Agent Skill about to be deployed is the same one the reviewers approved? The organization computes a checksum of the reviewed Skill and verifies it when deployment happens. A related question, the origin of the Skill's changes, is answered by using signed commits in the Skill repository to ensure provenance. In an enterprise versioning strategy for Agent Skills, these practices are grouped under integrity verification.